**Tailing and deduplication in Managed Agents sessions**

To tail a session is to read its events as they are produced. A Go client that reconnects to a Claude Managed Agents session partway through has two supplies of events: the list of past events and the live stream. Since an event on the stream may already have appeared in the list, the client reads the list first, stores every event ID in a set, and consults that set while tailing.

The loop below assumes that `stream` came from the beta call `client.Beta.Sessions.Events.StreamEvents`, opened before the listing, and that `seenEventIDs` is a `map[string]struct{}` filled from `ListAutoPaging`.

```go
tail:
for stream.Next() {
    event := stream.Current()
    if _, seen := seenEventIDs[event.ID]; seen {
        continue
    }
    seenEventIDs[event.ID] = struct{}{}
    switch event := event.AsAny().(type) {
    case anthropic.BetaManagedAgentsAgentMessageEvent:
        for _, block := range event.Content {
            fmt.Print(block.Text)
        }
    case anthropic.BetaManagedAgentsSessionStatusIdleEvent:
        if event.StopReason.Type != "requires_action" {
            break tail
        }
    }
}
if err := stream.Err(); err != nil {
    panic(err)
}
```

The set keeps growing during the tail, because each new ID is inserted before its event is handled. `AsAny()` exposes the concrete event type to the switch, and `stream.Err()` reports a failure once the loop ends.

The exit test depends on why the session went idle. A stop reason of `requires_action` signals that the session is waiting on the client, so streaming continues. Paused calls are answered at their own events and not at the idle event. The listing above omits that branch, and a complete client adds it for every `ask` call, including one in the history that has no confirmation and no result.